Coaches using a youth soccer league's assistant ask for fixture lists, and the developer wants Claude to pick up the scheduling instructions at those moments. Their one-line summary currently reads "Helps with league stuff," which names neither a task nor an occasion.

The instructions are an Agent Skill, and the summary is the `description` field in its `SKILL.md` frontmatter. At startup Claude has only each Skill's name and description in the system prompt, and it reads the rest when the Skill becomes relevant. An effective description is therefore specific, includes key terms, and states two things: what the Skill does and when to use it.

```yaml
description: Builds season fixture lists and assigns pitches and referees. Use when the user mentions fixtures, match schedules, rain-outs or referee assignments.
```

The first sentence covers what, the second covers when, and the whole stays inside the 1,024-character limit.